**Suppose a hostname in `egress.fqdnGke.hosts` starts resolving to a private IP. The chart's blocked ranges would catch that, wouldn't they?**

They wouldn't. The blocked ranges belong to the default egress mode of the `cma-sandboxes` Helm chart, which runs Claude Managed Agents (beta) sandboxes on Kubernetes. That default blocks private address ranges, the cloud metadata server, and the addresses in `egress.clusterCIDRs`.

The `fqdnGke` mode, available on GKE with Dataplane V2, works differently. It limits connections to port 443 on the hosts you list and keeps no list of blocked ranges. Whatever address a listed host's name resolves to is allowed. For that reason, `egress.fqdnGke.hosts` should contain only hosts whose DNS you trust.